Testing, securing and deploying a change are the tasks that follow once a pull request has been reviewed. A customer's existing policies, checks and approvals govern how Harness agents carry out those three tasks, according to the Claude Marketplace listing for Cosmos by Harness, a software factory platform powered by Claude. The listing's name for this capability is "Pull request to production".